**Running slash command checks in CI**

Claude Code slash commands can be tested on every push and pull request. An `ubuntu-latest` job runs `validate-command.sh` (structure) and `validate-frontmatter.sh` (frontmatter) over each `.claude/commands/*.md` file, then rejects leftover TODOs with this step:

```yaml
      - name: Check for TODOs
        run: |
          if grep -r "TODO" .claude/commands/; then
            echo "ERROR: TODOs found in commands"
            exit 1
          fi
```

Plugin-dev's command-development skill provides the full GitHub Actions workflow, named Test Commands, in its testing-strategies reference as `.github/workflows/test-commands.yml`.